The PowerPoint template that a fund's investor relations officer received from the design team already contains several slides, and she wants new decks to hold only her own material. The "Delete slides first" rule in the ppt-template-creator skill, part of the financial-analysis plugin in Anthropic's anthropics/financial-services repository, says that generated skills should always clear the template's existing slides before adding new ones. The generated SKILL.md does it with python-pptx: it opens the bundled template, removes slides one at a time until none remain, and only then adds slides from the layouts. `LAYOUT_IDX` stands for the index of the chosen layout.

```python
from pptx import Presentation

prs = Presentation("path/to/skill/assets/template.pptx")

# DELETE all existing slides first
while len(prs.slides) > 0:
    rId = prs.slides._sldIdLst[0].rId
    prs.part.drop_rel(rId)
    del prs.slides._sldIdLst[0]

# Add slides from layouts
slide = prs.slides.add_slide(prs.slide_layouts[LAYOUT_IDX])
```